**`errors.jsonl`**

`errors.jsonl` records infrastructure health for each round of the `/claude-api hillclimb` loop, which improves a Claude-powered app against a fixed eval. It covers retries, timeouts and served-model mismatches. The file determines whether a round's score can be trusted: a round whose error profile differs grossly from the baseline's is void and must be rerun, since it is not a comparable data point.